The project-artifact skill (anthropics/claude-plugins-official) includes a per-PR write-up template in HTML, pasted under the Workstreams table when a pull request merits more than a row. Its parts are What landed, Verification, a collapsible Confirmed findings table of bugs and fixes, Commits and Files. The heading carries a status pill styled by the template's `.pill.*` CSS classes:

```html
<h2>PR 1.0 — <a href="#">#NNNNN</a> · short title <span class="pill now">in review</span></h2>
```

`in review` uses `now`; `merged`, `tested ✓` and `verified ✓` use `done`.